**Moving from one client's matter to another**

When a practitioner using Anthropic's employment-legal plugin (claude-for-legal repository) turns to a different client engagement, the change comes down to one line in the practice-level CLAUDE.md, which becomes `Active matter: <slug>`. Before editing it, Claude is told to check for the file `matters/<slug>/matter.md`; a missing file leads to an offer to create the matter with `/employment-legal:matter-workspace new <slug>`. After the edit, the user is shown a summary of matter.md as confirmation of landing on the intended matter. This sequence is the `switch` subcommand, shown here with an example slug:

```
/employment-legal:matter-workspace switch zenith-renewal
```